**My link has `model=` set, but one person's Claude app opened on their usual model. Why?**

The Claude mobile app drops the `model` parameter of a `https://claude.ai/code/new` link and keeps the person's default model in any of three cases:

- The linked model isn't one they can choose in their model picker.
- Their organization sets the model for them.
- The linked model supports Auto mode, a Claude Code permission mode, and their default model doesn't.

On some Android accounts there is a further case: the app ignores any linked model that doesn't support Auto mode.

Check the app version too, since `model` requires iOS 1.261109 or Android 1.261118 or later. If they have no app installed, the browser opens the link and ignores `model`.